**Fastest, Fast, Moderate**

Comparative latency labels place each Claude model relative to the rest of the current lineup:

- Fastest: Claude Haiku 5.5
- Fast: Claude Sonnet 5.6
- Moderate: Claude Opus 5.6 and Claude Fable 5.2

The labels are relative rankings rather than measured times. The latency that an application observes depends on the length of the prompt, the length of the output, and the thinking effort.